**Found `[agent token removed]` in the middle of an MCP tool's error text. What put it there, and does it mean tokens can't show up in my sessions? Self-hosted Claude Managed Agents.**

Your Managed Agents server put it there. The MCP server repeated the agent identity token in its answer, and your server replaced it with that marker. Whether the entry uses `auth` or `agent_token_header`, the server doesn't give the token to the model or to the worker that runs the agent's shell and file tools.

The replacement is not a guarantee. It covers only a simple echo, like the error message you saw. An MCP server can still write the token into a tool result cut into pieces or encoded another way. The model reads that result, and so can anyone who can read the session's events, the worker included.